A contract-drafting app starts each session on Claude Fable 5.2, then hands the same transcript to Claude Fable 5.1 for follow-up edits. The developer expects the earlier reasoning to carry over along with the text.

It will not. Thinking blocks, which hold a model's reasoning from prior turns, cannot always be read by another model. No model released earlier than Claude Fable 5.2 or Claude Mythos 5.2 reads the thinking blocks those two produce. When such blocks are replayed to an earlier model, the Claude API drops them on that request, and no cache-preserving form of the drop exists. The handoff also loses the prompt cache outright, because caches are scoped to a model.

To keep both the reasoning and the cache, run the whole session on Claude Fable 5.2 and pass its thinking blocks back unchanged.